To find out which themes keep recurring in Intercom support conversations, a Claude Code user with the Intercom plugin only has to ask a question about their support data. The question automatically triggers a skill that retrieves conversations, picks out the recurring themes and returns a pattern report with prioritized recommendations. The skill that does this work is named Intercom Analysis.